**Security review question: which of our agent's tools can act without a human signing off?** We gave a Claude Managed Agents agent a few tools of our own in C#, including one that issues refunds, and I believed every tool waits for approval by default.

That belief is wrong for custom tools. A custom tool, defined in the beta C# SDK with `BetaManagedAgentsCustomToolParams`, runs with no approval step unless it carries a `PermissionPolicy` of its own. Until you set one, the refund tool executes without anyone confirming the call.

To change that, set the `PermissionPolicy` property on that tool's `BetaManagedAgentsCustomToolParams` object. For the review, go through each custom tool definition and note whether the property is present; any custom tool without it runs unapproved.